**Artifact tool size limit in Claude Code**

The Artifact tool in Claude Code publishes pages and files. Version 2.1.352 of Claude Code changed the tool so that it can publish pages and files of up to 32 MiB. The earlier limit was 23 MiB, so the release raised the maximum size by 9 MiB.